Anthropic's Files API entered beta on May 22, 2025, as part of the Claude Platform. It enabled developers to upload files and then reference those uploaded files in two places: the Messages API, and the code execution tool, which lets Claude run code in a sandboxed environment. The code execution tool launched in beta on that same date.